**Two short prompt edits against hallucinations**

Suppose an extraction prompt produces values that the document doesn't support. One added line can name the output for a missing answer, for instance `null`, and this is the technique of letting the model say "I don't know." Another line can require the supporting sentence to be extracted first, with the answer drawn from it, and this is called quoting before answering. Neither edit needs more than a line or two. Claude Academy's Introduction to Evals course applies both to the prompt of the fictional consultancy Meridian.